**`anthropic-version` across List Review Notices hosts**

The `anthropic-version` header, which is optional on the beta List Review Notices endpoint (`GET /v1/compliance/review/notices`), has the value `2026-10-21` in each of the endpoint's curl examples. The Claude Platform on AWS command and the Google Cloud (Anthropic managed) command both include this line, as does the command for `api.anthropic.com`:

```bash
-H 'anthropic-version: 2026-10-21'
```

The endpoint lists the compliance review notices that Anthropic sends to the organizations an API key can reach.